Tobias, a backend developer, remembers a frustrating pattern in Claude Code: Claude would finish reasoning about a bug, and before a single line of answer appeared the turn died with a server error. A colleague on a newer install says it rarely happens to her.

The difference can be the version. Before v2.1.284, Claude Code ended the turn with the error when a server error or overloaded response came after thinking was done but before any text or tool call began. From v2.1.284, Claude Code retries in that window, with a server error there getting at most two further attempts.

Claude Code also retries failures that come earlier, while nothing from Claude's response has streamed yet: server errors, overloaded responses and request timeouts. Tobias should move to v2.1.284 or later to get both kinds of recovery.